**`bash` and file tools in Claude Managed Agents**

`bash` and the file tools run in the sandbox in Claude Managed Agents (beta). In a cloud environment, each session gets its own isolated Linux container. Three things limit these tools: environment networking, the tool set, and permission policies. Their location differs from that of `web_search` and `web_fetch`, which run on Anthropic's servers, and from custom tools, which run in your application.